**Q: How much is too much for one financial analysis request to Claude?**

The general guideline for controlling data volume has three parts:

- **Companies:** limit a request to 3-5 companies when you want detailed analysis.
- **Metrics:** ask for specific line items, such as revenue or EBITDA margin, instead of entire financial statements.
- **Dates:** choose a range that matches your analytical need instead of requesting all available history.

Large data requests can slow the analysis down and produce overwhelming output that is difficult to interpret. Managing scope lets Claude process the request efficiently and present digestible results, and it matters most when you work with multiple companies or extended time periods.